**A report that always stops at twenty**

Raj, an operations analyst at a hotel group, exports the list of people who were given a popular scheduling Plugin. His export has exactly 20 rows, yet he knows the owner shared it with far more managers.

He is seeing only the first page. List Plugin Shares in the Claude Plugins API (Claude Enterprise organizations only) is paginated. The `limit` query parameter sets items per page, defaults to 20 and ranges from 1 to 100. Each response includes `next_page`, a string token or null. Raj passes the token back as `page`, which has a maximum length of 2048, and repeats until `next_page` is null.

```bash
curl "https://api.anthropic.com/v1/organizations/plugins/$PLUGIN_ID/shares?limit=100&page=$NEXT_PAGE" \
    -H 'anthropic-version: 2026-10-21' \
    -H "Authorization: Bearer $ANTHROPIC_API_KEY"
```

The first request omits `page`.